**Isn't my audience enough to keep strangers out?**

*I'm pointing self-hosted Claude Managed Agents at GitHub Actions tokens. My `issuer_url` and `audiences` are set, so only my workflows can authenticate, correct?*

That doesn't hold for this kind of provider. GitHub Actions, Google, and some others sign tokens for every one of their customers under a single issuer URL. Someone outside your organization can therefore obtain a token that comes from the same issuer and names your audience.

With such a provider, the `roles` entries in your `auth.issuers` entry, which map groups to roles, are the only barrier against outsiders. A typical setup such as mapping `"eng-*"` to `developer` is unsafe here. Set `groups_claim` to a claim whose values only your callers hold, list those values exactly without wildcards, and leave `default_role` unset.